Two network conditions decide whether an MCP server is reachable through a Claude Enterprise MCP tunnel. The connection has to use IPv4, and the server's address has to fall in an allowed range. Until you allow another range, only the RFC 1918 private ranges qualify. The component enforcing these conditions is the tunnel's proxy, and for an address outside the allowed ranges it writes `IP validation failed` to its log.